**Just checking: `GetClinicalNote` in Zoom's Healthcare API is the list call, even though the name sounds singular?**

Correct. In the endpoint table of the Zoom plugin's healthcare reference (in Anthropic's knowledge-work-plugins repository), the operation ID `GetClinicalNote` belongs to the operation summarized as "List clinical notes":

```
GET /clinical_notes/notes
```

The path is relative to the base URL `https://api.zoom.us/v2`, and it takes no note ID in the path. Take care with the similar name `GetaClinicalNote`, which has an extra "a". That ID identifies a different operation, `GET /clinical_notes/notes/{noteId}`, which retrieves one clinical note.